Workload Identity Federation lets workloads sign in to the Claude API with OIDC tokens that expire after a short time. The tokens are obtained from the identity provider that the organization already operates. Because authentication rests on these tokens, the workload has no long-lived API key that would need to be stored or rotated, and none that could leak.